Users do not always name the domain they need help with. Someone who would benefit from a CSV analysis skill may never use the words "CSV" or "analysis". To cover such requests, the author of an Agent Skill spells out the situations in which the skill applies and adds wording like "even if they don't explicitly mention 'CSV' or 'analysis.'" The Agent Skills advice for the `description` field calls this erring on the side of being pushy.